Automated reviews stopped on a billing service last week, and Tomás, a backend developer, cannot tell whether something broke or someone took the repository off the list on purpose.

A removal would show up in the Compliance API activity feed. The `claude_code_review_repository_removed` activity is recorded when a repository is removed from the org-level Claude Code Review configuration:

```
GET /v1/compliance/activities?activity_types[]=claude_code_review_repository_removed
```

The entry's `config_id` is the ID of the deleted repository configuration. Its `repo_name` and `repo_owner` hold the repository's name and owner as they were at deletion time. Tomás therefore searches for the name the billing service had on the day of the removal, which matters if the team has renamed the repository or moved it to another owner since. A matching entry means the repository was taken out of the configuration, and its `actor` field shows who did it.